**`finish_reason` of `length` may not mean the token limit**

If you call Claude through OpenAI SDK compatibility and see `length` in `finish_reason`, the token limit is one possible cause but not the only one. A structured outputs response that failed to match its schema is reported with this value as well. On models later than Claude 5.5, the Claude API's own name for that stop is `schema_enforcement_failed`.